Archiving is the permanent action that cuts off a research preview MCP tunnel in claude.ai whose banner reads "This is a beta tunnel," after any leak. An Owner does two things before it. On the **Tunnels** page, the Owner revokes each active Tunnels API key with **Manage keys** under **Tunnels API**. Then, in **Organization settings > Connectors** (claude.ai/admin-settings/connectors), the Owner removes every custom connector that points at the tunnel domain.